The **Raw** view of an agent in the Claude Console is where two web tool settings for Claude Managed Agents are entered: `user_location`, the approximate location for `web_search`, and `max_content_tokens`, the cap on fetched text for `web_fetch`. Domain filtering is handled elsewhere in the Console, since the agent form has its own allow-list and block-list controls for the web tools.